**Q: Loops in Claude Code sound useful, but I honestly don't know where to begin. What's a sensible first step?**

Delba de Oliveira and Michael Segner, authors of the Claude Code article "Loop engineering: Getting started with loops," suggest starting from work you already do. Choose a single task in which you are the bottleneck, then work out which piece of it could be handed off. They offer three questions: Can you write the verification check? Is the goal clear enough? Does the work arrive on a schedule? With an idea in hand, run the loop and watch the results, paying attention to places where it stalls or over-reaches. Then iterate on the loop based on what you saw.